A refusal sometimes reaches a Claude API application without any second model having been tried. One thing to look at is whether the request carried a schema. With structured outputs or strict tool use, there are cases where the response has `stop_reason` set to `refusal` and fallback, the resending of a declined request to a different model, is never attempted.